Building an inventory of his insurance company's Claude Plugins, an administrator named Kofi notices two oddities. One repository-synchronized Plugin shows a version number that differs from its manifest, and several older versions show no number at all.

Both follow from how the Claude Plugins API, available to Claude Enterprise organizations only, fills `manifest_version` on a `PluginVersion` object, the record of one stored version. Normally it comes from the manifest's `version`. For a synchronized plugin, the `version` of its `marketplace.json` entry can take the place of the manifest's value, so Kofi compares the number with that entry.

The blanks can come from the versions' age: claude.ai began recording this field in August 2026, and it is null for versions stored before then. It is also null when a label fails normalization, as `"latest"` does. Kofi uses the version's `id` for those rows.